Testing the email-agent demo from Anthropic's anthropics/claude-agent-sdk-demos repository, a freelance bookkeeper wonders what sort of question the search helper is built to handle. The guide at `email-agent/agent/CLAUDE.MD` answers with four sample requests suited to `inbox-searcher`, the subagent, or specialized helper agent, that finds emails through iterative searching:

- "Find all invoices from Q4"
- "Show me emails from my boss last month"
- "Search for emails about the project deadline"
- "Find all unread emails with attachments"

The samples pair a type of email with a period, a sender with a date range, and unread status with attachments, and one searches by topic alone. The first matches the bookkeeper's own year-end chore, so he can type it as written. The demo should run only locally on his personal machine, because it stores email credentials in plain text environment variables.